The configuration-change tests for a Keycloak realm confirm that it handles workload authorization grants from a self-hosted Claude Managed Agents deployment correctly. There are four changes:

- Remove one role at a time from the test agent's user.
- Change the MCP server's URL in every scope's mapper.
- Change the **Custom audience mapping** value.
- Replace the executor's claim name, which is set in the `jwt-claim-enforcer` executor.

After each change the test agent calls a tool, and the administrator looks for the expected result in that session's deployment log.